**The "Policy" tab in Organization settings > Plugins & skills**

The "Policy" tab under Organization settings > Plugins & skills is where Owners and Primary Owners of Claude Team and Enterprise organizations turn plugin sharing on or off. Plugin sharing uses the same toggles as skill sharing. Skill sharing enables sharing between specific people. Share with groups enables group sharing (Enterprise plans), and organizations with custom roles must also enable the Share skills with groups capability in the custom role. The Publishing setting on the same tab lets users publish plugins to the organization library.